When the `Estimated cost` line in Claude Code's `/usage` includes the note `at your organization's configured rates`, the dollar amount reflects contracted rates and not list price. The note means an administrator has placed a `modelPricing` table in the organization's managed settings. Without such a table, Claude Code prices the session's token counts at list price, and in both situations the amount shown is only an estimate.